**Q: We need a customer-facing assistant and one for our operations staff. Is that two separate generators in the Claude for commerce plugin?**

One command handles it. In the Claude Code plugin that ships with the Claude for commerce blueprint, `/scaffold-commerce-agent` can scaffold a shopping agent (the one customers use inside your app), a merchant agent (the one for people running the store), or both.

It works in order. First it interviews you about your stack. Next it plays the plan back to you, so you see what it intends before scaffolding begins. Then it scaffolds the agent or agents on the blueprint's reference packages. Have the details of your stack ready for the interview step.